A real-estate portal produces neighborhood guides in bulk, with Claude searching the web for each one. A few guides come back half done, and the developer's script either publishes them or restarts them from the beginning.

On the Message Batches API, Claude's asynchronous bulk interface, such a result may show `stop_reason: "pause_turn"`. That value means the turn did not complete: the server-side loop that runs tools like web search paused partway. The script should check each result's stop reason and hold back paused guides.

A paused turn can be continued. The developer submits the paused assistant content in a follow-up request, exactly as in the `pause_turn` continuation pattern. That follow-up can be another batch request or a synchronous Messages API call. One case differs: when the request enabled Resumable Messages (beta), it is continued in a later batch with its resumption token.